**`allowedPluginMarketplaces` in Claude Desktop v1.40609.0**

`allowedPluginMarketplaces` changed in two ways for third-party (3P) deployments in Claude Desktop v1.40609.0 (2026-08-27). Its Add menu in the Setup window gained prefilled entries for Anthropic's Cowork and Claude Code plugin marketplaces. The key also stopped being marked Beta, as did the built-in GitHub MCP preset and `otlpTracesEnabled` in the same release.